While building a dashboard, a front-end developer at a software startup decides to show a small label for the source of each collection of Plugins. He needs the complete set of possible values so that no case falls through.

The beta Plugin Marketplaces reference of the Claude API defines a type for this, `BetaPluginMarketplaceSource`. Plugin marketplaces are where Plugins live, and the source type takes exactly one of five string values:

```
"directory"
"github"
"gitlab"
"manual"
"public_git"
```

The one-line summary of the type reads `"directory" or "github" or "gitlab" or 2 more`, and the two remaining values are `"manual"` and `"public_git"`. His label lookup therefore needs five entries. All five are lowercase, and `"public_git"` is written with an underscore, so his string comparisons should use those exact spellings.